Tomás is writing a client that shows the names and descriptions of workflows offered by a Model Context Protocol (MCP) server. Now he needs the actual instruction text and is searching for a special download method.

The MCP Skills extension (`io.modelcontextprotocol/skills`) uses the existing `resources/read` method for this. It fetches both a skill's `SKILL.md` instructions and its supporting files, with the file's URI in `params.uri`:

```json
{
  "jsonrpc": "2.0",
  "id": 3,
  "method": "resources/read",
  "params": {
    "uri": "skill://code-review/SKILL.md"
  }
}
```

The result holds a `contents` array whose items carry `uri`, `mimeType` (here `text/markdown`) and `text`. Beside it are `resultType: "complete"`, `ttlMs` and `cacheScope`. The example assumes protocol revision `2026-07-28` or later and omits the required `_meta` request metadata for brevity. Reading `SKILL.md` this way does not activate the skill by itself; the host loads it through its skill-loading path.